**A deferred tool's JSON shape**

A deferred tool in the Claude API is a regular tool definition with a single addition. `defer_loading` sits at the top level, beside `name`, `description` and `input_schema`:

```json
{
  "name": "get_weather",
  "description": "Get current weather for a location",
  "input_schema": {
    "type": "object",
    "properties": {
      "location": { "type": "string" },
      "unit": { "type": "string", "enum": ["celsius", "fahrenheit"] }
    },
    "required": ["location"]
  },
  "defer_loading": true
}
```

With the tool search tool, available on Claude 4.5 and later models, this definition stays out of Claude's context until a search by Claude discovers it.